Congratulation cards at a real estate agency are meant to show the day an agent finished a Claude course. The script that fills them in throws a missing-key error on some records and prints an empty date on a few others.

These are two separate cases in Claude Academy enrollments read through the Admin API. The finish time lives in `status.completed_at`, and that field is present only when `status.type` is `completed`. An `enrolled`, `in_progress` or `withdrawn` status doesn't have it at all, which explains the missing key. On a completed enrollment, the field holds the UTC time of completion, or `null` if the date isn't known:

```json
"status": {
  "type": "completed",
  "completed_at": null
}
```

The script should use `status.type` to decide who finished, then print a card without a date when `completed_at` is `null`.